The **Recently blocked** tab, a `PermissionDenied` hook, and the conversation are the three places that reveal the command or URL behind a denial by Claude Code's auto mode classifier. On the tab, which is in the terminal's `/permissions` dialog, highlight the action's row. The hook receives the exact input programmatically. In the conversation, find the tool call, and press `Ctrl+O` to open the transcript viewer if the call appears shortened or folded into a summary line.